**Records Versus Structure: Two Tool Groups in the HubSpot Integration for Claude**

A CRM (customer relationship management system) holds records, such as a particular contact or deal, and it also has a structure that defines what those records look like. The tool names in the HubSpot integration for Claude, offered through the Claude marketplace, reflect both layers.

| | Record tools | Schema and property tools |
|---|---|---|
| Count | Five | Six |
| Named for lookup | `get_crm_objects`, `search_crm_objects`, `query_crm_data`, `search_owners` | `discover_hubspot_schema`, `get_properties`, `search_properties` |
| Named for management | `manage_crm_objects` | `manage_custom_properties`, `manage_custom_pipelines`, `manage_custom_object_types` |

The record group lines up with the capability that the listing puts first: searching and updating contacts, companies, deals, tickets, campaigns and more, all from inside Claude. Only one of its five tool names begins with `manage_`, and the other four begin with get, search or query.

The structure group is split evenly, with three lookup names and three management names. A schema is the layout of a data system, and a property is a field on a record. Each of the three management tools in this group has "custom" in its name, covering custom properties, custom pipelines and custom object types.

Pipelines show why the distinction matters. The marketplace listing says users can forecast pipeline, qualify leads and update deal stages in seconds. Moving one deal to a new stage is a change to a record, whereas `manage_custom_pipelines` is named for the pipelines themselves and belongs with the structure tools.